Leaving unapproved customers in a workspace that has no 30-day retention, and then accepting terms, gives them zero data retention (ZDR) before Anthropic has approved them. The Default Workspace carries this risk just as other such workspaces do, because ZDR access to the covered models switches on in all of them. Claude Platform vendors whose customers apply to Anthropic should finish separating traffic first. The exception is a vendor using only a model with a later date from Anthropic. The terms that have this effect are the Platform Zero Data Retention terms.